Suppose a deployment of Claude Desktop on 3P with Google Cloud's Agent Platform has no authentication settings at all: no `inferenceVertexCredentialsFile`, no OAuth client keys, no Workforce Identity keys and no `inferenceCredentialHelper`. The device is still searched for credentials. The Google client library looks at `~/.config/gcloud/application_default_credentials.json`, then moves on to the metadata server of the environment. That order is the standard Application Default Credentials search path.